**Q: We wrote a handful of skills that every session of our cloud agent should have. I'd rather not download them from somewhere each time a sandbox starts. Options?**

Ship them with the agent. Built-in Agent Skills, the ones bundled with the agent itself, can be packaged as static assets inside the agent's deployment artifact. They are then available in every session, and no external fetching is needed.

That suits a cloud-hosted or sandboxed agent, which can't read the user's local filesystem. It also differs from how the other scopes work there: project-level skills come along with a cloned repository, while user-level and organization-level skills have to be provisioned from an outside source such as a configuration repository, skill URLs or packages, or uploads.